**Planning an upgrade for an older Claude integration**

An integration that wants newer Claude models or features cannot get them through the legacy text-completion interface, which they don't support. Upgrading to API version `2026-10-21` forces the question for projects using the Ruby, Java, Go or TypeScript SDK, or the `ant` command-line tool, because that interface is removed from all of them. Its name is the Text Completions API, and calls to it should be rewritten against the Messages API.